**Roles and settings don't transfer from Claude for Government Web**

An administrator who expects the old web app's roles and administrative settings to appear after the move to Claude Desktop won't find them. Users can copy their own conversations and projects from Claude for Government Web, but roles and settings aren't copied. The agency's administrators configure the Claude for Government admin portal on their own, and they start with the setup wizard.